Asking an Anthropic contact is the step to take for a company that hopes to have a model trained further on additional data, for example to match a particular writing style. The reason is that the Claude API does not currently offer this kind of further training of a pretrained language model, a process called fine-tuning.